**We use prompt caching with Claude from a Rust job, and I'd like the cached prompt to last an hour. All I've used so far is `CacheControl::ephemeral()`. What do I pass?**

Set a TTL (time to live) on the cache control. In the Claude API's Rust SDK, you build a `CacheControlEphemeral` and give it the one-hour value:

```rust
CacheControlEphemeral::new().ttl(CacheControlEphemeralTtl::OneHour)
```

Pass that expression as the cache control in place of `CacheControl::ephemeral()`. At the request level, which caches up to the last cacheable block, it looks like this:

```rust
let params = params.cache_control(
    CacheControlEphemeral::new().ttl(CacheControlEphemeralTtl::OneHour),
);
```

Here `params` is your `MessageCreateParams`. Because the Rust SDK is in beta, a minor release such as 0.1 to 0.2 can change these names.